Before switching a support-ticket agent to a new Claude configuration, a team needs evidence from its own traffic. It samples several logged production tasks in realistic proportions, defines a check such as "ticket closed", and logs cost next to score. It charts score versus spend for each model tier at multiple effort levels. A second model is added only for a gap that effort cannot close; the suite is re-run, and the pairing must beat the single model's entire curve. The winner runs in shadow on some traffic before cutover, and the suite stays running. This is Anthropic's four-step method for measuring a workload.